**How to use a limit reset in Claude**

A limit reset restores usage on your Claude account. When your account has one, you can apply it from Claude on the web, Claude Desktop or Claude Mobile.

**Before you click**

Decide whether now is the moment you want, because a reset can't be undone once it is used. You are not required to hit a limit first, so the timing is yours to choose. An unused reset does expire on the day and time listed on the offer. If yours has an expiry, you can read the date in Settings > Usage.

**Steps**

1. Open Claude on the web, Claude Desktop or Claude Mobile.
2. Go to Settings > Usage.
3. Find the Limit resets section and click "Reset for free."
4. Click "Reset for free" again to confirm.

**The second place to find the button**

Settings is one of two routes. When you reach a usage limit, Claude shows a message about it, and that message carries the same "Reset for free" button. Someone who is stopped in the middle of a conversation can use the reset from there. Someone who wants to use it before any limit is reached, for instance because the expiry date is close, goes through Settings > Usage instead.